`low`, `medium`, `high`, `xhigh` and `max` are the levels that `effort` accepts in the `model` config object of a Managed Agents (beta) agent. Each level has two spellings. It can be written as a plain string, or wrapped in an object under the key `type`. The lines below both select the `high` level for Claude model `claude-opus-5-6`.

```python
# Python values for `model` on client.beta.agents.create
as_string = {"id": "claude-opus-5-6", "effort": "high"}
as_object = {"id": "claude-opus-5-6", "effort": {"type": "high"}}
```